An idle event in Claude Managed Agents can report a failure instead of a finished turn. When the failure is terminal, the client should stop consuming the session's event stream and look up what went wrong through `sessions.retrieve()`, which is `client.beta.sessions.retrieve(session.id)` in the TypeScript SDK and is where the error state is checked. The case is recognizable on the `session.status_idle` event, where `stop_reason.type` equals `retries_exhausted`, as opposed to `end_turn` for normal completion.